**One vivid failure**

A single striking transcript can seem to reveal exactly what is wrong with a Claude-powered app's prompt. Rebuilding the whole prompt around it, however, makes eval scores fall more often than any other move in iterative tuning. The better course is to count how many cases exhibit the behavior and size the edit to that count, point to the traces that support it, and phrase it as a description of behavior, leaving the failures' own content out of the prompt. The trap has a name: overgeneralizing from one case.